**Can Claude merge my pull request while I'm away?**

A merge remains possible if your branch rules allow you to merge without anyone else's approval, because Claude works with your code host sign-ins. Claude Code does put a barrier in place. On turns that no message from you started, Claude's direct `git` and `gh` commands for force-pushing, enabling auto-merge, approving or merging are blocked. That barrier has gaps, since a hook, a permission rule or another session setting can let such commands through. These blocks are part of the watch, the continuing pull request work that `/ship` and `/steward` start.